A proposal for an entirely new skill in the TRES Finance plugin for Claude Code prompts questions about the workflow to automate, the team members who would use it and how frequently, a walkthrough of a concrete use, and the required data source, whether the TRES MCP, an external API or local files. A request for a feature or an improvement prompts questions about the problem solved, the current workaround, the ideal experience and the frequency of the need. Both lists are instructions to Claude in the `tres-request-skill-update` skill.